Days, not hours, is the response time for certain companies in the Enterprise Frontier Safeguards beta, and Anthropic asks no 24/7 coverage of them. Their alerts belong in a queue that a person looks at every working day. Anthropic expects Safety Cases (potential policy violations sent for a team's own review) to arrive rarely. This lighter coverage is for a company that accepted the terms without confirming the program requirements.